TELUS, a Canadian communications technology company, operates hundreds of specialized and vastly different technology systems. That fragmentation initially stood in the way of innovation and collaboration. Justin Watts, Distinguished Engineer at TELUS, said in Anthropic's customer story that before generative AI, connecting the systems took complex custom integrations that were prohibitively expensive and time-consuming. In Watts's words, AI now serves as a "universal translator" between systems.